# Worked example: four errors, four CMake edits for the Zoom Video SDK

Suppose a developer is building a Linux application on the Zoom Video SDK, with headers under `include` and the SDK library under `lib/zoom_video_sdk`. Four errors turn up in the course of the work. Each is resolved with the CMake fix given by the Zoom plugin's "Common Build Errors" guide, part of a partner-built Claude plugin in Anthropic's knowledge-work-plugins repository. In the code, `${CMAKE_SOURCE_DIR}` stands for the project's top directory and `${PROJECT_NAME}` for its build target.

The compiler first stops at `zoom_video_sdk_api.h: No such file or directory`. The developer adds two directories to the header search path:

```cmake
include_directories(
    ${CMAKE_SOURCE_DIR}/include
    ${CMAKE_SOURCE_DIR}/include/zoom_video_sdk
)
```

Next comes "ISO C++17 does not allow dynamic exception specifications". The guide's answer is that the SDK requires C++17, so the developer sets that standard:

```cmake
set(CMAKE_CXX_STANDARD 17)
set(CMAKE_CXX_STANDARD_REQUIRED ON)
```

At link time the build reports ``undefined reference to `CreateZoomVideoSDKObj'``. The cause the guide names is that `libvideosdk.so` has not been linked. One line points the linker at the library folder, and a second attaches the library under the name `videosdk`:

```cmake
link_directories(${CMAKE_SOURCE_DIR}/lib/zoom_video_sdk)
target_link_libraries(${PROJECT_NAME} videosdk)
```

The last failure, also from the linker, is a set of missing Qt symbols. Five Qt5 libraries go into the link list beside the SDK: `Qt5Core`, `Qt5Gui`, `Qt5Network`, `Qt5Qml` and `Qt5Quick`.

```cmake
target_link_libraries(${PROJECT_NAME}
    videosdk
    Qt5Core Qt5Gui Qt5Network Qt5Qml Qt5Quick
)
```